A discernment toolkit is a set of practices and workflows a person uses to validate Claude's work. Anthropic's Education Report "How people check Claude's work" highly recommends identifying one as tasks given to AI grow more difficult and complex. Among the 129 Claude Academy participants interviewed for the report, the most confident discerners shared one trait: they had a good toolkit.